**Requests over a cloud or self-hosted session's connection**

The connection of a cloud or self-hosted Claude Code session can carry requests for settings, permission rules, hooks or status. Claude Code 2.1.325 (November 13, 2026) changed those requests so that they return less information or are refused. The settings, rules and hooks that actually apply inside the session did not change.